**Test plan: negative cases for a federated token exchange client**

This plan checks that a client handles rejections from `POST /v1/oauth/token`, the Claude Platform endpoint where Workload Identity Federation (WIF) trades an identity provider's JWT for a short-lived Anthropic token. A federation rule (`fdrl_...`) decides whether the JWT is accepted. All errors use the standard API error shape.

| Case | Input | Expected result |
| --- | --- | --- |
| 1 | Malformed `federation_rule_id` | `400 invalid_request_error` |
| 2 | A required body field left out | `400 invalid_request_error` |
| 3 | `workspace_id` set to `staging` | `400 invalid_request_error`, with a message naming the expected format |
| 4 | ID of an archived or nonexistent rule | `401 authentication_error` |
| 5 | No `workspace_id`, with a rule enabled for all workspaces or for several | `401 authentication_error` |

Case 3 fails because the field accepts only a well-formed `wrkspc_...` ID or the literal `default`, which is deprecated.

In cases 1 to 3 the message states the problem. Expect no entry in the Claude Console's authentication history, since these requests are refused before the rule's organization is confirmed.

Case 4 cannot tell missing from archived, or from a JWT not authorized for the rule. One error covers all three to prevent enumeration. A `401` lacking a history entry usually means that the rule ID was not recognized.

When testing through an Anthropic SDK, assert on `WorkloadIdentityError` or the language's equivalent: `Anthropic::Credentials::WorkloadIdentityError` (Ruby), `error` (Go), `UnexpectedStatusCodeException` (Java), `WorkloadIdentityException` (C#), or `OAuthException` (PHP). Each exposes the HTTP status and the body's error details. Skip request ID assertions in C# and PHP, because those two SDKs don't give one.